**Why paging targets are confirmed one by one**

If mined incident history were poisoned or simply misread, the rows naming who gets @-mentioned or paged are the ones that would be weaponized. Those names should get "eyes one by one, not skimmed inside 40 drafts". For that reason, Anthropic's oncall-kit pulls all routing-tree handles and correlation-row action targets out of the draft playbooks and puts them on separate lines for a human to confirm. This checklist is required at the Phase 1 (Mine) gate of the `oncall-setup` skill.